**Questions and answers: how does an agent learn from a team, according to a Code with Claude session?**

*Which session is this about?*

It is the Code with Claude session on teaching agents to learn from your team, which has its own page on claude.com with a short summary and a recording.

*How is the team's judgment supposed to reach the agent?*

It is supposed to arrive automatically. One subject of the session is closing the feedback loop, meaning the cycle that carries reactions to an agent's work back to the agent. In the words of the session page, the loop is closed "so team judgment flows back automatically."

*What kind of skills does the session discuss writing?*

The session deals with skills that shape an agent's thinking rather than dictate its actions. The page draws the contrast directly, describing skills "that teach agents how to think (not what to do)."

*How often does the agent get better, and by what means?*

The session page says that the agent improves itself daily. It does so by treating instructions as code.

*What does treating instructions as code involve?*

Three steps are named: the instructions are edited, then reviewed, then merged. These are the steps of a pull request, or PR, which is a proposed change that others examine before it is merged into shared code. The page says the agent's instructions go through them like any PR.